**`Bash|Monitor` matcher and `Monitor(tail *)` (Claude Code hooks)**

`Bash|Monitor` is a matcher that includes the Monitor tool, as does `.*` or an omitted matcher. With one of these, and either no `if` field or an `if` naming Monitor, the hook receives the Monitor call's own input and its `allow` and `updatedInput` take effect on the command. A condition such as `Monitor(tail *)` follows Bash command matching.

```json
{
  "hooks": {
    "PreToolUse": [
      {
        "matcher": "Bash|Monitor",
        "hooks": [
          {
            "type": "command",
            "if": "Monitor(tail *)",
            "command": "/path/to/check-monitor.sh"
          }
        ]
      }
    ]
  }
}
```